`ContainerParams` is the type that carries Agent Skills in a Claude C# SDK request. Its `Skills` property holds `SkillParams` entries, and it is used together with the code execution tool type `CodeExecutionTool20260521`:

```csharp
new ContainerParams { Skills = [new SkillParams { ... }] }
```

The `...` stands for the skill's own fields. Agent Skills are non-beta, so the request goes through `client.Messages.*`. Output is retrieved afterwards by calling `client.Files.Download(fileId)` and then `ReadAsStream()` on the response.